**Q: A colleague told me that under Anthropic's single agent loop kit you're supposed to throw a new skill away if it doesn't change the score. That seems harsh after the work of writing it. Did she get that right?**

She did. The skill template in the anthropics/single-agent-loop-kit repository requires a "with and without test" before a skill ships. You record two numbers: the score with the skill and the score without it. When the two are the same, the template's instruction is direct: "If they match, delete the skill." The test is one line of the pre-ship checklist at the end of `skill/templates/skill-template.md`. It fits the kit's wider method, in which every change is scored on the same eval before and after.